**Preventing stdio MCP servers from starting**

Local MCP servers that communicate over stdio can come from a developer, a project, or a plugin, including one offered through the organization's own marketplaces. To stop Claude Code (version 2.1.335 or later) from launching them, an administrator turns off **Allow local MCP servers** in the Enterprise Admin Console at **Desktop 3P > Connectors**. Two limits apply. Any server Claude Code reaches by URL, `localhost` included, is outside the switch. And flipping it mid-session leaves a running server from developer or project settings alive until that session closes.